A heavy Claude user who has bought all the discounted credit allowed in a month is not cut off from usage credits, which cover use beyond the plan's included limits. What changes is the price: further usage is charged at the standard usage credit rate, with no discount. This is what happens upon hitting the monthly purchase cap for usage bundles, set at $2000 on Pro, Max, and Ultra and $3000 on Team.